The dependency map in the `close-management` skill of Anthropic's finance plugin organizes month-end close tasks by what must be complete before the next task can begin. It has five levels, and each level after the first depends on completion of the one before it. Level 1 has no dependencies and can start immediately at T+1, the first business day after month-end. Its seven tasks are cash receipts/disbursements recording, bank statement retrieval, payroll processing/accrual, the fixed asset depreciation run, prepaid amortization, accounts payable (AP) accrual preparation and intercompany transaction posting.